The "Output format" part of the sub-agent prompt that Claude Opus 5.5 generated in the Claude Cookbook recipe "Using Haiku as a sub-agent" (March 13, 2024) tells Claude Haiku 5.5 how to lay out its findings. Headings must match the prompt's sections. Numbers go in tables with the columns Metric | Current Quarter | Prior-Year Quarter | $ Change | % Change. Figures stay exactly as reported, including units and period labels. Page or section references are requested where possible, and the answer ends with a 3–5 sentence summary of the quarter's main net sales drivers, based only on the document.